Architecture question from an engineer sizing up the work: "If we add Anthropic's advisor tool to our Claude API requests in Go, how much handler code are we signing up for? Our custom tools each need a function plus a result sent back."

There is no handler to write for this one. The advisor tool is Anthropic-defined and server-side, so it involves no `tool_result` round-trip: your application doesn't execute it and doesn't send a result back. The work on your end is declaring it. It is in beta, so you add `OfAdvisorTool20260301` to `Tools` on a `client.Beta.Messages.New` call and pass `anthropic.AnthropicBetaAdvisorTool2026_03_01` in `Betas`. Choose the advisor model with care, because it must be >= the executor (the top-level model), and invalid pairs return 400.